Halfway through preparing a monthly summary from her Voyado data in Claude, a campaign coordinator named Ines notices something that she thinks could work better. She would like to pass the idea on to the company behind the product, and she asks a colleague whether there is a way to do so.

Her colleague points out that the plugin she is using, Voyado Customer Engagement from the Claude marketplace, already has one. The plugin's listing states that it "Includes an optional tool for sending improvement suggestions to Voyado." Among the plugin's three tools, `FindDataTool`, `RunDataTool` and `SuggestImprovementTool`, the last one carries a matching name.

Two details in that sentence matter to Ines. The suggestions go to Voyado, which is the recipient she had in mind. The tool is also optional, so whether to send her idea this way is her choice.